**If an admin turns the Compliance API off, do any endpoints stay up?**

In general, none do. Each endpoint of the Claude Compliance API responds with a 400 `invalid_request_error` reading "Compliance API is not enabled for this organization" until the API is enabled, so switching to a different endpoint won't get around it. There is a single exception. A linked Claude Console organization with Enterprise Frontier Safeguards keeps a specific set of endpoints working while its parent organization's Compliance API is off. That covers only those endpoints and only that kind of organization. Everyone else needs the API enabled before resending.